**Detecting session events in the Claude Agent SDK**

To learn that compaction has just happened in a Claude Agent SDK run, look for the subtype `"compact_boundary"`. A host that is exiting, or a Remote Control disconnection, is reported as `"worker_shutting_down"`. Status banners that the agent loop sends as plain text come under `"informational"`, and the run's session metadata comes under `"init"`. All four values appear in the `subtype` field of `SystemMessage`, the type that reports session lifecycle events. In the TypeScript SDK, only `"init"` is a subtype of `SDKSystemMessage`, and the other three are standalone members of the `SDKMessage` union.